A ski-resort concierge bot is due to take guest questions tonight, and its developer wants proof that the workspace's safety records now land in the resort's own Amazon S3 bucket. The plan so far is to save the setting and flip traffic over.

Customer-owned storage, part of Enterprise Frontier Safeguards (EFS, in beta), keeps a workspace's Sealed Safety Data in a bucket in your cloud account, but the change isn't immediate. Send test requests containing no sensitive data until new objects arrive under `slab/` or `safeguards-data/slab/`. After that, wait 10 more minutes and keep sending only test requests. Anthropic's servers don't all pick up the change at once, so Sealed Safety Data might still go to Anthropic-managed storage during that window. This check doesn't work if another workspace already writes to the bucket; in that case, ask your Anthropic account team first.